When a user asks to make an Unbounce page responsive or to modernize it, and the page is an imported Classic variant built with absolute positioning, the variant can be rewritten through Unbounce MCP as clean responsive HTML. That rewrite is the task of `mcp-modernize`, a skill that comes with the Unbounce Landing Page Builder plugin in the Claude marketplace.